**Producing a `.mobileconfig` or `.reg` file without hand-writing it**

To get a `.mobileconfig` or `.reg` export for Claude Desktop on third-party (3P), with values checked and per-provider requirements displayed along the way, an administrator can work inside the app itself. The menu path is **Developer → Configure Third-Party Inference…**, and it leads to the in-app configuration window. Most settings are simpler to set there than by writing a profile or registry policy manually, and the window produces either file format directly.